**Finding out why Claude Code's sandbox stopped something**

A folder can be on your allowed list and still refuse writes from sandboxed commands when the path to it runs through a symbolic link. Claude Code 2.1.359 (January 5, 2027) began warning about exactly that situation. For Linux users who want to see which requests the sandbox turned away, the same version put a list of those blocked requests into the transcript view. Running `claude --version` shows whether your installation is at least that version.